**Timeline of a demand letter's files in litigation-legal**

All demand letters in the Litigation Counsel plugin (`litigation-legal`) of Anthropic's claude-for-legal repository move through the same sequence: intake → draft → send → checklist. Each letter has its own folder, `demand-letters/[slug]/`, where the slug is the folder's name. The files in it line up with the stages.

1. **Intake.** The folder's first file, `intake.md`, records context gathering, strategy, leverage and privilege filters.

2. **Draft.** The workflow's second command, `/litigation-legal:demand-draft [slug]`, runs an FRE 408 / privilege / waiver checklist and drafts the letter as a `.docx`. That letter is `draft-v1.docx`, with v2 and v3 following as it is iterated. The same command writes `checklist.md` and offers to create a matter, a tracked entry in the counsel's portfolio.

3. **Send.** From this moment the sent file is fixed, because the `demand-letters/` README says never to overwrite a sent draft.

4. **Checklist.** Although the drafting command writes it, `checklist.md` is a post-send checklist. Its items are delivery, copies, calendared deadlines and follow-up. It is distinct from the FRE 408 / privilege / waiver checklist run during drafting.

5. **Later revision, if needed.** When a letter that has gone out needs changes, for example a supplemental demand, the README directs the counsel to start `draft-v2.docx`. Its stated reason is that "The history of versions is itself useful record."